"For production, host your own signaling server." That advice appears in the Zoom plugin's guide to Collaborate mode and applies to Zoom Apps that synchronize state with Y.js, the CRDT library it recommends for collaborative editing. The guide gives the warning alongside a note about a sample that depends on public Y.js signaling servers instead: Zoom's texteditor app, published at github.com/zoom/zoomapps-texteditor-vuejs.